Nadia, a florist with a sprained wrist, sees two icons in the Claude mobile app's text field and isn't sure which to press. Sometimes she only wants to avoid typing. At other times she wants to hear the answer while arranging stems.

The Claude apps cover these needs with two separate features. Dictation converts speech to text, so she can type a prompt by speaking it, which handles the sore wrist. Voice mode is a full two-way conversation in which she speaks to Claude and Claude speaks back, which fits the moments when her eyes and hands are on the flowers. To start voice mode on iOS or Android, Nadia taps the sound wave symbol that sits next to the microphone icon.